A lab technician at a university typed his team's settings and an API key into the app's own configuration window, and now he wonders where those entries ended up on disk. In Claude Desktop on third-party (3P), configuration entered that way is called locally authored configuration, and it is saved in the `configLibrary/` folder of the application-data directory. On his Linux workstation, that directory is `~/.config/Claude-3p/`. API keys in these files are encrypted where the app can use the device's secure storage, so the encryption depends on that storage being usable. The rest of the locally applied configuration isn't encrypted by the app. He should also know that a managed profile can replace this configuration, which matters if the IT department later deploys one to his workstation.